**List Compliance Group Members (Claude Compliance API)**

List Compliance Group Members is an endpoint of the Claude Compliance API that returns the members of a single group. It uses the HTTP GET method, and its path contains one placeholder, `group_id`, which identifies the group whose members are listed:

```
GET /v1/compliance/groups/{group_id}/members
```

A caller replaces `{group_id}` with the identifier of the group in question before sending the request.